**So say I ask the Observability Agent something about one of my repos. What actually happens between my question and the answer showing up?**

The communication flow diagram for the Observability Agent, a Claude Agent SDK recipe in Anthropic's claude-cookbooks repository, traces seven messages among four participants: you, the agent, the GitHub MCP server and the GitHub API. Your query about the repository goes to the agent first. The agent then connects to the GitHub MCP server via Docker and requests data from it. Next, the MCP server fetches the information from the GitHub API, and the API returns the data to the server. The server passes results back to the agent in a step labeled "Process results". Finally, the agent displays the answer to you.